**Q: Linux. Ctrl+V won't paste my screenshot into Claude Code. What's missing?**

It may be a clipboard package, and the on-screen message names it. Claude Code 2.1.332, released November 25, 2026, improved the Ctrl+V message on Linux so that, when images can't be read from the clipboard, it tells you which package to install: `wl-clipboard` or `xclip`.

Install the package that the message names, then try pasting the image again. If your message mentions neither package, run `claude --version` to see whether you are on a release older than 2.1.332.